**How do I wipe my chat history in the Claude add-in for Excel?**

Open the add-in's settings, find "Chat history", and select "Delete all". In Claude for M365, that removes every saved conversation for your user in the Office app where you selected it, and then starts a new chat. The scope is one app at a time, so selecting it in Excel clears your Excel conversations and not the ones you had in Word or PowerPoint.

Claude for Outlook goes one step further. There, "Delete all" also deletes what Claude has learned about your writing, such as your writing style guide and draft preferences, so check that you are willing to lose those too.